**Leaving `startupTimeout` unset on a Claude Code plugin LSP server**

`startupTimeout` is an optional field in a Claude Code plugin's language server entry, found in `.lsp.json` or the `lspServers` manifest key. When the entry omits it, requests wait for the server to start. That wait is tied to a second field, `requestTimeout`, which defaults to `60000` milliseconds. If startup takes longer than `requestTimeout`, Claude's LSP tool calls return an `is still starting` error immediately, and they keep doing so until the server is ready.